Taking away, for one channel, a capability that @Claude was already granted at the organization level is not something a channel binding can do. Whatever an org-level policy bundle granted remains in place after another bundle is bound to the channel agent scope. The `config-guide` skill of `claude-tag-troubleshoot`, a plugin in the GitHub repository `anthropics/claude-tag-plugins`, gives the reason: these bundles, called identity profiles, only add capabilities.